An endowment analyst reviewing a buyout proposal notices two gaps. The headline payoff ignores what the fund manager takes, and the company's founder apparently plans to keep a stake, which nobody has reflected in the amount the fund must put in.

Both points appear in the notes of the returns-analysis skill in Anthropic's anthropics/financial-services repository. The skill tells Claude to "Always show returns both gross and net of fees/carry where applicable", carry being the manager's share of profits, so the figures before and after those deductions both appear.

It also tells Claude to ask about management rollover and co-invest if relevant. Rollover is managers reinvesting their stake, and co-invest is other investors putting in money alongside the fund. Both change the equity check, and the skill's MOIC (multiple on invested capital) formula divides exit equity value by equity invested.